**Q: I'd like to try the DCF skill from Anthropic's financial-services repo, but I haven't got a revenue forecast of my own. I assume I can't use it until I come up with growth numbers?**

You can use it without your own numbers. The dcf-model skill in anthropics/financial-services, which builds discounted cash flow (DCF) valuations, has two minimum inputs. One is a company identifier, which can be either a ticker symbol or the company's name. The other is growth assumptions, meaning revenue growth rates for the projection period, and here the skill lets you say "use consensus" instead of supplying rates. Other parameters, such as the length of the projection period or scenario cases, are optional.